Even a single error disqualifies the database backup that you make before upgrading self-hosted Claude Managed Agents. Don't start the new release on top of it: the upgrade's migration can't be undone, and a rollback might depend on restoring this backup. Find the cause, correct it, and repeat the backup, remembering that the `age` encryption tool overwrites an existing file of the same name. For confirmation that the good backup actually loads, you can also test the backup.